**Q: Our system prompt spells out every safety rule for our store's agent. That should be enough, right?**

Not according to Anthropic's September 2, 2026 guide to effective commerce agents. It says the prompt is where safe behavior starts, but in commerce it can't be where safety is enforced. The reasoning is that failures are financial and often irreversible, and a prompt rule is "one injection or one bad sample away from being skipped." Enforcement belongs in the harness, the code that runs the agent loop and its tools. The guide's safety rules are enforced in code on both the consumer-facing agent and the merchant-facing agent, and each is defined once so that every runtime shares it.